**How to build and maintain a lead list with the Crustdata plugin for Claude**

1. **Describe the target.** Tell Claude your ideal customer profile, meaning the kind of company and decision-maker that you want to sell to. Crustdata's Claude marketplace listing says that 150+ filters are available, including industry, location, headcount, funding, technologies, job title and seniority.

2. **Size the market.** Ask for a count of matches to see how many fit the profile.

3. **Build the list.** Ask Claude for the matching companies and decision-makers. The plugin's company tools include four with search in their names: `crustdata_company_search_db_v2`, `crustdata_company_search_v2`, `crustdata_company_search_semantic` and `crustdata_company_search_by_technology`.

4. **Enrich the companies.** Enrichment adds data to a record that you already have. For a company, Crustdata can add industry, headcount growth, funding rounds, investors, tech stack and web traffic. Other company tools in the plugin are `crustdata_company_enrich_v2`, `crustdata_company_identify_v2`, `crustdata_company_technographics` and `crustdata_employee_reviews`.

5. **Enrich the people.** For each decision-maker, the plugin can supply a work email, a phone number, full work history and education.

6. **Read around the account.** Crustdata can search social posts, search the web and read web pages.

7. **Set a watch.** A watch sends new matches onward, and Crustdata can deliver them to a webhook, to Slack or to Google Chat.